Condensing a detailed manual into a set of rules lowers token spend but makes unusual cases harder to judge. The Claude Cookbook found this on August 9, 2026 while testing cost levers on a Claude API claims agent. One setup cost $0.0188 and $0.0187 per task, less than any other interactive configuration, and missed the same claim, CLM-003, in both trials for a score of 9/10. That setup used Haiku models as subagents with Sonnet deciding the outcome, an approach the guide calls subagent routing.